**Q: I've built basic embedding search before. Does the RAG part of Claude Academy's Amazon Bedrock course go beyond chunking and embeddings?**

Yes. The "Retrieval Augmented Generation" (RAG) module of the Claude Academy course "Claude with Amazon Bedrock" starts with material you probably know: an introduction, text chunking strategies, text embeddings, the full RAG flow and a lesson on implementing that flow. The four lessons after those are the ones to look at: BM25 lexical search, a multi-search RAG pipeline, reranking results and contextual retrieval. The module ends with a quiz on Retrieval Augmented Generation. It comes directly after the "Tool use" module in the course outline.